**How do I revoke a custom Claude iOS widget's access to a connected app or to Claude?**

Open the widget in Artifacts, tap "···," then "Permissions," and turn off the switch. For a connected app (a connector), tap "Pause widget and delete data"; the widget loses its saved data. On the web, open the menu on the widget's title, then "Details," then "Permissions."

The widget stops at once on the device you're using. On other devices, it stops the next time it tries to use the app or Claude, or when you open the Claude app. It then says "Update in Claude." These widgets are in beta on Pro, Max, and Ultra.